**Two Google Cloud listings for Claude Sonnet 5.6: two IDs?**

*Google Cloud shows Claude as "Google managed" and also as "Anthropic managed". I assume each one has its own model string, and that anything on AWS gets a prefix?*

Neither assumption holds. Both forms of Claude Models on Google Cloud use the plain ID `claude-sonnet-5-6`. So do the Claude API, Microsoft Foundry and Claude Platform on AWS.

Of the six platforms that offer Claude Sonnet 5.6, the single exception is Amazon Bedrock (bedrock-runtime), which takes `global.anthropic.claude-sonnet-5-6`. Watch the two AWS-related options in particular: Amazon Bedrock needs the prefixed ID, while Claude Platform on AWS keeps the unprefixed one.